A film student maintains a command-line tool that sends subtitle files to Claude for punctuation cleanup. Classmates run it on feature-length files, and several have asked for a printed price before they confirm.

Token counting on the Claude API gives the tool what it needs. In TypeScript, the pattern has three steps: count the planned request with `client.messages.countTokens`, multiply `input_tokens` by the per-token input price, and format the amount. For `claude-opus-5-6`, input costs $4 per 1M tokens, or $0.000004 each.

```typescript
const countResponse = await client.messages.countTokens({
  model: "claude-opus-5-6",
  messages: messages,
  system: system,
});

const estimatedInputCost = countResponse.input_tokens * 0.000004;
console.log(`Estimated input cost: $${estimatedInputCost.toFixed(4)}`);
```

`toFixed(4)` prints four decimal places, so amounts below a cent stay visible. The printed value is an estimate in dollars and covers input only, so the confirmation prompt should keep the words "input cost" and not present it as the total.